A newer model version can cut the bill and the score together. In one Anthropic research comparison, savings ranged from 20% to 61% at each effort level tested, and they came with a drop of 4.7 to 7.0 points. The measurement covered the 44 DeepResearch Bench II tasks on which every model was scored. Claude Fable 5.1 was the costlier, higher-scoring model in that pairing, and Claude Fable 5.2 was the cheaper, lower-scoring one.